**Why Claude Code blocks a risky action rather than prompting**

When a Claude Code session stops a risky action without asking you about it, a classifier may be at work, checking most actions in the background. That behavior belongs to the permission mode named Auto. Whether a session begins there depends on the version. Before v2.1.283, only Pro, Max, Ultra and Team plans have Auto as the built-in starting mode. From v2.1.283 onward, interactive terminal sessions and VS Code sessions have it as their built-in starting permission mode.